**Q: Goal for my Claude MCP setup: two calendar tools on, everything else off, and only one of the two described to the model up front. Possible in one toolset?**

Yes. An `mcp_toolset` in the beta MCP connector (Messages API) can mix an allowlist with per-tool settings. `defer_loading: true` keeps a tool's description from being sent to the model initially and is used with the tool search tool.

```json
{
  "type": "mcp_toolset",
  "mcp_server_name": "google-calendar-mcp",
  "default_config": { "enabled": false, "defer_loading": true },
  "configs": {
    "search_events": { "enabled": true, "defer_loading": false },
    "list_events": { "enabled": true }
  }
}
```

`search_events` overrides both defaults, so it is enabled with `defer_loading: false`. `list_events` overrides only `enabled` and inherits `defer_loading: true` from `default_config`. The server's remaining tools are disabled.